**Noise rules for latency deltas**

The noise rules are the conditions a latency difference must clear before it counts in an eval hill-climb, the loop that changes a Claude-powered app and reruns a fixed eval. There are four:

- Interleave the configurations being compared.
- Run three full passes for the configuration you keep, and three for the baseline it is compared with.
- Keep the measuring client and path fixed.
- Report "can't tell" when that is what the data shows.